A volunteer coordinator at an animal shelter typed one line into a chat, asking how to make scheduling less chaotic, and realized he had given almost no detail about how the shelter actually runs. He wants an orderly way to get from a vague frustration to a workable fix.

The workflow improvement planner use case in Claude.ai gives him three stages to follow:

1. He asks Claude to create an artifact that serves as a planning template, with questions about the process he wants to improve.
2. He works through that template thoughtfully until it captures the scheduling challenge.
3. He brings the completed template back to Claude and asks it to design a solution.

The template is only the middle step. The finished document goes back to Claude so that the solution fits the shelter's needs and constraints.